**Worked example: reading a Claude-in-Slack rollout from the activity feed**

Kavita, an organization admin, wants to reconstruct how a Claude Code agent was set up in Slack. She lists activities from the Compliance API (GET `/v1/compliance/activities`) and finds six relevant entries, shown here in the order in which they happened.

1. `ccr_slack_channel_joined`. Claude's Slack app joined a public channel because an organization administrator requested it.
2. `ccr_agent_slack_binding_created`. The agent was assigned to a Slack channel as its dedicated agent. The same type covers assignment to a whole workspace, and `ccr_agent_slack_binding_deleted` would mark a removal.
3. `ccr_agent_updated` with `updated_fields` equal to `["is_virtual"]` alone. This type records changes to an agent's configuration, and this particular value signals that an auto-provisioned agent was promoted to a configured one. Either an update request that targeted the agent or the binding of an agent proxy profile to it can cause the promotion.
4. `ccr_agent_slack_access_scope_created`. The agent gained access to read or write in an additional channel, beyond the one it is assigned to. Revocation would appear as `ccr_agent_slack_access_scope_deleted`.
5. `ccr_channel_manager_added`. An org owner or admin assigned one member to manage the Claude-in-Slack configuration of a single channel. The reverse is `ccr_channel_manager_removed`.
6. `ccr_role_channel_assignment_updated`. An org owner or admin set or replaced the list of channels that holders of an RBAC role may configure through the delegated Claude-in-Slack channel-manage surface.

Kavita notes that entries 5 and 6 both delegate configuration, the first to a person and the second to a role. She finds no `ccr_role_channel_assignment_deleted`, the event after which the role would grant zero channels.